Opening the Claude app at least weekly is needed for any Claude-made Home Screen widget that relies on a connected app, Claude, location, a scheduled task, or a chat. Roughly seven days away from the app can halt new content and bring up "Update in Claude," and the widget stops reading location after seven days. Its scheduled task continues regardless until deletion. Custom widgets in Claude for iOS are a beta for Pro, Max, and Ultra plans.